**What does a call to Claude's beta Messages API actually do, and is it only for one-off questions?**

It handles both one-off questions and longer exchanges. In the beta Messages API of the Claude API, you create a message with `POST /v1/messages`. The request carries a structured list of input messages containing text, images, or both, and the model generates the next message in that conversation. A single query is just a list with one `user` message in it. Multi-turn conversations work too, but they are stateless: you supply the prior turns in the `messages` parameter of each request, and the model writes the turn that comes after them.